At a training company, an operations engineer has a list of chores: schedule the organization's meetings automatically, pull reports on them, and add or remove staff accounts as people join and leave. None of this should wait for a human to click through a login screen. The "Backend Automation with Server-to-Server OAuth" guide in the Zoom plugin for Claude describes this kind of project. It is written for a backend service that automatically creates and manages meetings for an organization, generates meeting reports, and provisions and deprovisions users. Two further conditions define the scenario: no user interaction is required, and the service needs API access across the whole Zoom account. Server-to-Server OAuth, a machine-to-machine authentication method, is the approach the guide uses for such a service.